To tell finished calls from waiting ones in a Claude API response that mixes Anthropic-run and client-run tools, match IDs. Take the `id` of each `server_tool_use` block, or each `mcp_tool_use` block from the MCP connector, and search the same response for its result block. Finding one means the call is done and requires no action. Finding none is the only indication, since no dedicated flag exists, that you are looking at a deferred server tool call.